Niamh, a café owner in Ireland, is in a dispute with her landlord. She has been teaching herself lease doctrine with a study assistant and wonders whether it can tell her what to do next.

The law-student plugin in Anthropic's claude-for-legal repository says it is the wrong tool for that. Its cold-start-interview skill has Claude tell someone facing a real legal issue of their own to find a lawyer, and names the jurisdiction's lawyer referral service as the fastest route:

- US: the state bar
- England & Wales: the SRA or Bar Standards Board
- Scotland, Northern Ireland, Ireland, Canada, Australia: the Law Society
- Elsewhere: the jurisdiction's equivalent

It also mentions legal aid organizations for individuals and local law school clinics, which can point people onward. For Niamh, the named route is the Law Society. She can still use the plugin to learn the area, provided she doesn't confuse learning with advice.